"Cut the cost of tool-heavy workflows" is the lesson on costs in the Claude Academy course "Tool use with the Messages API". It is the only lesson in the group "Costs of tool-heavy requests". In the course order, it comes after the lessons on tools that Anthropic provides and directly before the course quiz.